Fuzzing, rules-based analysis, and secure software configurations are the traditional security tools that one company in the Powered by Claude directory on claude.com says it improves. The same listing states that the company builds custom tools aimed at specific vulnerabilities. Both claims come from Trail of Bits, which uses Claude to enhance program analysis of source code.